A staff engineer at a healthcare scheduling company is wary of handing a restructuring job to an AI. Her fear is returning from a meeting to find work already built on a decision she never looked at.

Step 0 (Audit) of Anthropic's single-agent-loop-kit sets a rule against that: "Do not build on a verdict the person has not seen." A verdict is the decision given to each agent in the system, one of `main`, `fold`, `merge:<other>`, `as-tool` or `keep`.

Claude presents the verdict table at a check-in, points out the verdicts it is least sure of, and asks "Are these verdicts right?" When the person agrees, Claude ticks "Verdicts agreed" in the status list of the plan, `single-loop/PLAN.md`. Nothing in the code changes during the audit, so she sees the verdicts while her system is still as she left it.